**`status[]` query parameter**

`status[]` filters the results of the Claude API endpoint `GET /v1/organizations/spend_limit_increase_requests` by request status. It is optional and takes an array of `SpendLimitIncreaseRequestStatus` values. Three values are allowed: `"approved"`, `"denied"` and `"pending"`. Omitting `status[]` returns requests of all statuses. In this curl call, `-g` keeps the brackets literal.

```bash
curl -g "https://api.anthropic.com/v1/organizations/spend_limit_increase_requests?status[]=pending" \
    -H 'anthropic-version: 2026-10-21' \
    -H "Authorization: Bearer $ANTHROPIC_API_KEY"
```